**Disabling Claude voice mode for an Enterprise organization**

Claude voice mode is a beta feature for spoken conversations with Claude, and it is available on all plans, including Enterprise, through Claude Mobile, Claude Desktop, and the web. An Enterprise owner who would like to disable voice mode for their organization should reach out to Support. The Help Center article on how to get support is at https://support.claude.com/en/articles/9015913-how-to-get-support.